**Caching in Claude projects**

Project caching stores documents uploaded to a Claude project for future use. When that content is referenced again while it is still cached, the cached portions count less against usage limits than new content does. A user can therefore work with the same documents repeatedly without using up messages as quickly. The benefit is not permanent: caches expire after a period of inactivity. On returning to a project after a long break, the first message counts that content in full again.